**Handing build logs to Claude**

Community plugins for a note-taking app are compiled by a slow job, and the logs contain whatever text and markup the plugin authors wrote. The Python agent pastes them raw into its reply, and two builds running together look alike. With async tools on the Messages API, the output that a slow call delivers in its later `tool_result` should be handled as untrusted text. State where it came from and escape its angle brackets:

```python
return f"Output of the build of {plugin}:\n" + output.replace("<", "&lt;").replace(">", "&gt;")
```

Anthropic's Python example does the same for a test run, with the prefix "Output of the tests of api:". The rule also covers failures: if an exception message quotes the log, label and escape the quoted part before it goes out with `"status": "failed"`. Repeating the plugin's name has a second use, because it can help Claude tell the calls apart.